**Suppose a removed Claude Tag channel sits in a workspace where Claude is on. If a teammate mentions Claude there later, does it pick up where it left off?**

It doesn't. Because the removed Slack channel inherits Claude being on, Claude answers that mention, and the mention sets the channel up again in Claude Tag. The new setup has a new ID, no settings of its own, and none of the deleted memory, meaning what Claude had kept about the channel between sessions.

In the Claude Tag API (beta, Claude Enterprise organizations only), requests with the old ID return `404` after the removal. A script that stored the previous `slch_` ID needs to look up the new one.